After signing the paperwork for his first pull request to Claude for Legal, a legal operations analyst expects to keep sending changes for months. He wonders whether his later work falls under the same terms and what Anthropic commits to on its side. The Claude for Legal Individual Contributor License Agreement v2.2 applies to Contributions "(present and future)" that he submits to Anthropic, PBC, so the changes he sends later are covered along with the first. In return, Anthropic shall not use his Contributions in a way that is contrary to the public benefit or inconsistent with its bylaws. The bylaws that count are the ones in effect at the time of the Contribution.